"Where do I lower what your app can charge us?" asks the finance manager of a museum that uses an exhibit-label writing tool. The developer searches her own backlog for a spending-control feature she assumed she would need to build.

With Linked billing, a beta feature of Claude Platform OAuth on the Claude API, a customer's Claude organization pays for an app's usage, and the controls sit on Anthropic's pages instead of inside the developer's product. The customer approves the app there, sets any spend cap there (the monthly dollar amount the app can bill), and unlinks it there. Once approval is done, the museum changes the cap or removes the connection on its Linked platforms page, https://platform.claude.com/keys/linked-platforms. The developer's reply to the finance manager is that link.